**`app_privilege_token`, `userZAK` and `onBehalfToken` in the Zoom Meeting SDK**

`app_privilege_token`, `userZAK` and `onBehalfToken` correspond to the three authorization options in the Windows Meeting SDK reference of the partner-built Zoom plugin (anthropics/knowledge-work-plugins). `app_privilege_token` holds the App Privilege Token, also labeled OBF, which the reference recommends for bots. `userZAK` holds the ZAK token, short for Zoom Access Key. `onBehalfToken` holds the On Behalf Token, described as being for specific use cases. They matter because, beginning March 2, 2026, apps joining meetings outside their account must be authorized.